An engineer at a property management startup is building an internal admin form. Staff will use it to edit the customer records that the company keeps in the Claude API, and he needs to know which inputs the form can offer and which must be filled in.

The form maps to the Claude API's Update User Profile endpoint, `POST /v1/user_profiles/{user_profile_id}`. A user profile is a record of an entity that a platform serves through the API. The endpoint accepts four body parameters, all optional:

- `access_type`, which replaces the stored access type
- `external_user_details`, the platform's stated details about the entity
- `metadata`, key-value pairs merged into the stored metadata
- `name`, which replaces the stored name

Two headers are also optional: `anthropic-version` and `anthropic-workspace-id`. Fields that are not sent keep their values, so the form can submit only what a staff member edited.